Tropic appears in the Claude marketplace on claude.com, filed among the plugins. Its tagline reads "Save money on Software + AI contracts". The listing carries an "Add to Claude" option, which is how a user connects Tropic to Claude. According to the listing, the connection lets a user benchmark their software and AI pricing against verified technology transactions.